**The `webhooks-2026-10-07` beta header**

`webhooks-2026-10-07` is the beta header value for organization webhooks on the Claude API, the feature that sends events about your organization to a URL you register. It must accompany every Admin API request under `/v1/organizations/webhooks`, whether you list, create, get, update, or delete an endpoint, or replace its signing secret.

```
anthropic-beta: webhooks-2026-10-07
```

Anthropic's SDK and CLI add the header on your behalf.